Yusuf's diagnostics page lists the versions of the libraries that his service runs. For Anthropic's AWS package he types the number into a constant by hand, and it goes stale whenever someone upgrades and forgets to edit it. He would prefer to read the package's own metadata from code.

Version 1.2.0 of the AWS SDK package in Anthropic's TypeScript SDK repository (anthropic-sdk-typescript), released on 2026-12-09, added support for importing package.json from each package. A package.json file is the manifest that holds a package's name and version.

Yusuf should upgrade to 1.2.0 or later, import the package's package.json, and display the version recorded there in place of his hand-maintained constant.